**Q: Step 1 of report-pack: what goes in, what comes out?**

In Step 1 of the report-pack skill, part of Anthropic's Small Business plugin, Claude invokes another skill called `report-builder`. The input is either the owner's description of the pack they want or the name of a pack saved earlier. Three things come back: a chat summary, an XLSX workbook, and a saved definition of the report. `report-builder` owns the spec (the definition of what the report contains), the data pull, the math, and the workbook, and report-pack tells Claude not to rebuild any of that within report-pack itself.